Onboarding a new engineer to Claude Models on Google Cloud (Anthropic managed) raises a question about location, because IAM permissions are checked on either a workspace or the Anthropic organization. The grant itself goes on the Google Cloud project. There you assign the engineer one of three predefined roles that bundle the permissions, choosing among `roles/claude.admin`, `roles/claude.user`, and `roles/claude.viewer`.